**A default MCP Inspector test may not match Claude Code's connection**

A developer who tests an MCP server in the MCP Inspector with default settings may be using a different protocol version than Claude Code will. Taking Claude's place fully means connecting the same way Claude Code connects, so the gap is worth knowing. MCP labels its versions by date. Left at its default, the Inspector speaks 2025-11-25. Recent Claude Code releases request the following version and adopt it when the server supports it: 2026-07-28.